**A permission rule with no tool name**

Entering a rule such as `rm -rf` without a tool name produces something that Claude Code would skip the next time it starts. As of version 2.1.332, dated November 25, 2026, such a rule was turned away on entry, with an explanation of why. The command that received this check is `/permissions`.